Who is joining and what role they get are the two things that the request body states when a user is added to a Workspace with the Claude API. The Workspace itself is identified in the URL path.

```json
{"user_id": "user_01WxYzAbCdEfGhJkMnPqRsTu", "workspace_role": "workspace_developer"}
```

In the Create Workspace Member endpoint, the User's ID travels as the string `user_id`, and the new member's role travels as `workspace_role`, which accepts any Workspace role except `workspace_billing`.